# Internal help thread: EFS on Amazon Bedrock

**Posted by Tomás, platform engineering**

We plan to offer Enterprise Frontier Safeguards (EFS) to our end customers (the companies that use our product) through Amazon Bedrock. We have a promptable offering and a non-promptable one. Where should their traffic run? I also want to create the user profiles this afternoon, and we can reshuffle customers between them later.

**Reply from Hana, infrastructure**

On Amazon Bedrock, the answer to the first question is a separate account. It stands in for the external organization that a company would otherwise keep apart from its internal one. You need only one such account, because the promptable and non-promptable offerings can share it.

**Reply from Wen, product operations**

Please hold off on profiles for the non-promptable offering. When a non-promptable offering runs on a cloud platform, the step that comes before creating any user profiles is asking our account team which requirements apply. The same step would apply if we had chosen Claude Platform on AWS, which counts as a cloud platform here.

**Follow-up from Tomás**

Can't we guess now and correct it once they answer?

**Reply from Wen**

Reshuffling is limited. An end customer's user profile shouldn't change at all, and if it has to, it can't change more than once in any 30-day period. A wrong guess followed by a correction uses that one change, and a second fix for the same customer would have to wait.

**Resolution**

Hana is creating the separate Amazon Bedrock account. Wen has written to the account team, and profile creation for the non-promptable offering waits on the reply.